Google Docs cataloging is a feature for the Claude Enterprise plan, described in Anthropic's April 15, 2025 announcement of Research. Enterprise administrators can enable it for the entire organization, and its purpose is to improve Claude's retrieval quality and accuracy. When cataloging is on, Claude uses a specialized index of the organization's documents to find information, even when that information is buried in lengthy documents or scattered across multiple files.